Hannah's dashboard shows one encryption key per region for her company's use of Claude on Google Cloud's Agent Platform. It crashes whenever a region is missing from the data.

Missing regions are normal in the Claude API's beta Google-managed project data controls, read with `GET /v1/organizations/providers/google/projects/{project_number}/data_controls` and the header `anthropic-beta: google-managed-data-controls-2026-09-01`. The `cmek` (customer-managed encryption key) control has one of two types. With `disabled`, it is off and has no keys. With `enabled`, at least one region has a key, and two maps keyed by region code appear:

- `external_key_ids` gives the External Key ID (`ekey_...`) configured for each region and leaves out regions with no key.
- `status` gives each region's status, and a region that the organization is not offered may have no entry.

Hannah checks `type` first and treats every region lookup as optional.